A backend developer named Oluwaseun wanted Claude Code to reach his team's Sentry account. He registered Sentry's hosted server from his terminal, listed his servers, and saw a warning where he hoped to see a connection. He assumed he had mistyped something.

Nothing was wrong. Sentry's MCP (Model Context Protocol) server is protected by OAuth, and Claude Code adds such a server with the same command used for any hosted server:

```bash
claude mcp add --transport http sentry https://mcp.sentry.dev/mcp
```

Here `--transport http` says the server lives at a URL, and `sentry` is a name he chose. Running `claude mcp list` right afterward shows the server with `! Needs authentication`. That status is the expected one at this stage and stays until Oluwaseun completes the browser sign-in, which he starts from the `/mcp` panel inside a Claude Code session.